Cached prompt prefixes on Claude Platform belong to the speed at which requests run. Fast mode requests (`speed: "fast"`) and standard-speed requests do not share them. As a result, when an application falls back from fast mode to standard speed, for instance after a rate limit error, the fallback request results in a prompt cache miss, even if it repeats a prefix cached at fast speed.